The **Not copied to your storage** option lets a Claude Platform workspace save its Enterprise Frontier Safeguards (beta) **Sealed Safety Data storage** setting alone. You select it under **Safety Case and Transcript storage** on the workspace's Data retention page in the Claude Console, in place of an Amazon S3 bucket. The option isn't always present. When the page leaves it out, contact your Anthropic account team.